Ctrl+C shuts down the example Zoom Video SDK bot for Linux in an orderly way, and a termination signal does the same. Both signals are routed to one function early in `main`:

```cpp
signal(SIGINT, signalHandler);
signal(SIGTERM, signalHandler);
```

On either signal, `delegate->stop()` is called and `g_main_loop_quit(g_loop)` ends the blocking GLib loop, after which the cleanup code runs. The handler is named `signalHandler` and belongs to the Session Join Pattern example in the partner-built Zoom plugin of the anthropics/knowledge-work-plugins repository.